**The Equity Research Initiation Report Template: purpose and production rules**

Anthropic's GitHub repository `anthropics/financial-services` bundles skills into vertical plugins, one for each area of financial services. The equity-research vertical plugin contains a skill called initiating-coverage, and among that skill's files is `assets/report-template.md`, titled the "Equity Research Initiation Report Template". It supplies the structure to follow when building a comprehensive equity research initiation report, and it serves as a guide for constructing the final document.

Although the template is itself a markdown file, the report must not be. Claude is told to produce a Word `.docx` file with the DOCX skill, using proper styles, headers/footers and formatting. The opening note states the rule plainly: "The actual report MUST be created using the DOCX skill. DO NOT generate markdown content."

Charts come before the document. The template asks for 20-30+ chart images, generated in Python with matplotlib or plotly before the Word file is created. The actual PNG or JPG files are then embedded within the text sections at appropriate locations.

Two formatting rules govern how the material is laid out. The first is maximum density: every page should be packed with information, with text, charts and tables interspersed throughout. The second forbids orphaned sections, which the template describes as a section header standing alone or a single chart occupying its own page. The chart rule and the layout rules point the same way, since all of them place visuals among the prose.